**Why an MCP server answers 400 when headers and body disagree**

When a load balancer routes on a header while an MCP server executes from the body, the two can act on different values. To prevent that, a server that processes the body, rather than just passing it along, has to compare the two, Base64-decoding header values where needed, and return `400 Bad Request` on any failure. This MUST-level duty on the Model Context Protocol's Streamable HTTP transport is the header–body validation rule of SEP-2243, created 2026-02-04. As a Final proposal it records the accepted design, while authoritative requirements live in the current specification.